**`jsonschema:` struct tags in the Claude Go SDK's tool runner**

`jsonschema:` tags describe the fields of a handler's input struct in the Go SDK's tool runner (beta), where a handler is the function that runs when Claude calls a tool. The SDK reflects on that struct, which also carries `json:` tags, to generate the tool's JSON schema. Tag entries include `required`, repeated `enum=` values and `description=`. A separate `jsonschema_description:` tag can also hold the description.

```go
type GetWeatherInput struct {
	Location string `json:"location" jsonschema:"required" jsonschema_description:"The city and state, for example, San Francisco, CA"`
	Unit     string `json:"unit,omitempty" jsonschema:"enum=celsius,enum=fahrenheit,description=Temperature unit"`
}
```